**`0700` and `noexec,nosuid,nodev` for browser downloads**

Mode `0700` and the mount options `noexec,nosuid,nodev` are the settings for the download directory of Claude's browser toolset (beta, Python and TypeScript SDKs). Create the directory yourself with that mode and mount it with those options. It should also be inaccessible to any other tool Claude can call, a shell or a file tool for example. Once a file arrives, neither run it nor read it into the conversation before a person has made that decision.